**Briefing: auditing someone else's work with `/claim-chart`**

**Purpose.** Step 6 of the civil workflow in the `/claim-chart` skill (Litigation Counsel plugin, Anthropic's claude-for-legal repository) is an audit that runs in the review sub-mode. It applies to an opposing party's motion for summary judgment (MSJ) brief, a motion to dismiss, or a draft from outside counsel.

**Questions asked.** For each element of the claim, the audit asks whether the evidence cited by the author actually proves it. It also asks where their chart is thin and what the strongest counter is.

**Technical risk.** Verbatim text from adversarial material can be dangerous in a spreadsheet. The skill names opposing counsel's contentions, deposition transcripts, discovery productions, competitor product manuals, third-party prior art and scraped web pages. A string such as `+WEBSERVICE(...)`, `=HYPERLINK(...)` or `=cmd|...!A1` gets executed as a formula, so opening the chart can lead to data exfiltration or remote code execution (RCE). Quoting under RFC 4180 does not stop this on its own, since the leading `=` is still interpreted.

**Mitigation.** Claude is told to put one apostrophe (`'`) in front of any cell value that begins with `=`, `+`, `-`, `@`, tab (`\t`) or carriage return (`\r`), whether the output is CSV, XLSX or Sheets. Affected cells are logged so that the reviewer can tell which quotes were neutralized.

**Limits.** The output carries the line "This skill does not conclude." That line sorts elements into mapped/supported, needing evidence or in a gap state, and disputed (construction-dependent in patent mode), and states that attorney judgment is required. Every pin cite, case, column/line and deposition page:line still has to be verified against the original material.